**Q: Just confirming something from a code review: in a React Native app on the Zoom Meeting SDK, we ought to verify that the SDK is initialized before letting someone join or host a meeting, correct?**

Yes, that matches the recommended flow. The Zoom plugin for Claude, which is partner-built and lives in the anthropics/knowledge-work-plugins repository, has the app check `isInitialized()` before meeting actions. The check is the third step of its React Native lifecycle. It follows wrapping the tree with `ZoomSDKProvider` and the one-time `initSDK` call, and it precedes the point where the user chooses `joinMeeting` (participant) or `startMeeting` (host, with a ZAK).